**Q: I've got a working feed URL for a new regulator. I believe it goes in my CLAUDE.md rather than the plugin's catalog file. Have I got that right?**

That's right. For the reg-feed-watcher skill in Anthropic's claude-for-legal regulatory-legal plugin, the source catalog says a new feed is added to the user's regulatory-legal CLAUDE.md under **Feed configuration → Direct regulator feeds**. The entry needs four details: the source name, the URL, the format and what it covers. When no feed exists, the source goes under **Sources without feeds** instead, and you decide how to monitor it: manual checking, email or change detection. The catalog notes that email forwarding requires a Gmail/Outlook MCP integration and that web-page change detection is not currently built in.